**Root route of a Claude Tag gateway**

The root route is a route at the gateway address itself, with no path, that a Claude Tag gateway needs for the connection check, the console's one-time test when you connect the gateway. It answers an empty `POST` by verifying the identity token and reporting whether the token's subject is accepted: 2xx if it is, 401 or 403 if not. It does nothing else. Agents (Claude's identities in Slack channels) normally call a path, and one that calls the root route receives the same accept-or-reject answer.